`Anyone in your connected Slack workspaces` is the default option of the `Who can tag Claude` setting for Claude Tag, the Team and Enterprise product that has Claude work in Slack. With it, anyone in the workspace can use Claude Tag in channels, whether or not they have a Claude account. It also extends to the other company's people in a Slack Connect channel where Claude Tag answers.